**Headed sections in a live transcript**

*My eval script should print a heading, then Claude's reasoning, another heading, then its reply, all while streaming. Which events do I watch in TypeScript?*

Two of them. In a Claude API stream, `content_block_start` tells you which kind of block is opening, and `content_block_delta` carries its content. Switch on `event.type`:

```typescript
for await (const event of stream) {
  switch (event.type) {
    case "content_block_start":
      if (event.content_block.type === "thinking") console.log("\n## Reasoning");
      if (event.content_block.type === "text") console.log("\n## Reply");
      break;
    case "content_block_delta":
      if (event.delta.type === "thinking_delta")
        process.stdout.write(event.delta.thinking);
      if (event.delta.type === "text_delta")
        process.stdout.write(event.delta.text);
      break;
  }
}
```

Here `stream` comes from `client.messages.stream`. On Claude Opus 5.6, send `thinking: { type: "adaptive", display: "summarized" }`, because its thinking text is empty by default.